Every failed request in Lucía's monitoring dashboard shows up as "400", so her on-call team cannot tell an oversized image from a badly named server. Someone has started matching on the wording of error messages.

The beta Claude Messages API (`POST /v1/messages`) puts a specific code in the response body at `error.details.error_code`. Many different codes share HTTP status 400, among them `image_dimensions_too_large` and `mcp_server_name_invalid`, so the code separates cases that the status lumps together. These codes come in addition to the general HTTP errors that any method can return, and the dashboard still needs to handle those.

Lucía logs the code beside the status, allowing for errors that have none:

```python
error = body["error"]
code = (error.get("details") or {}).get("error_code")
log(status, code)
```